Whether research material goes to an AI tool is not always a yes-or-no choice: it can be shared, changed first, asked about first, or not shared at all. A scientist's agreements and institutional policy have the final say, and a more cautious answer than the suggested sort is acceptable. This four-way sorting exercise appears in the lesson "Decide what data you can share with AI", part of Claude Academy's AI Fluency for Scientists (beta).